# Decision guide: which values does a computer toolset driver convert?

Use this guide when your driver for Claude's computer use tool returns screenshots whose size differs from the real display. It covers the beta class `BetaAbstractComputerToolset20260801` in the Anthropic Python and TypeScript SDKs.

One rule underlies every case. Claude expresses points as pixel positions in the screenshots your driver returned, and the SDK delivers those points to your tool methods exactly as sent, without scaling them.

| Value | Direction | What to do |
| --- | --- | --- |
| `coordinate` | Screenshot to display | Convert before acting |
| `start_coordinate` | Screenshot to display | Convert before acting |
| Both corners of a `zoom` `region` | Screenshot to display | Scale by the same factor |
| Position reported by `cursor_position` | Display to screenshot | Apply the reverse conversion |
| Click or scroll with no `coordinate` | None | Act at the cursor |

The forward formula in Python is `x * display_width // screenshot_width`, with the same form for y using the heights. The reverse swaps the two sizes.

**Is a point present?** In `left_click`, `input.coordinate` is either `[x, y]` or empty: `None` in Python, null or undefined in TypeScript. An empty value means a click wherever the cursor already is, so test for it before calling your conversion.

**Is `input.text` relevant?** Not to geometry. In `left_click` it names a modifier key to hold during the click, such as `"shift"`.

**Did the last call return a `zoom` image?** That has no bearing on the decision. Claude's following points still refer to the full screenshot rather than the zoomed picture, so the driver keeps one factor and needs no separate mode after a zoom.